Starting with AI in individual business operations, moving on to integration with enterprise-wide systems, and ending with the development of AI-native applications is a sequence for adopting AI in three phases. Anthropic's case study credits this progression with enabling measurable improvements for clients that include top Japanese companies with global operations. The approach was developed by Nomura Research Institute (NRI).